**Choosing a Node.js version for a service that calls the Claude API**

Two checks decide whether a Node.js release is a supported home for Anthropic's TypeScript and JavaScript library. The release must be 20 LTS or newer, and it must not yet have reached end of life (EOL). Node.js 18 fails the first check, and any end-of-life release fails the second. These are the Node.js requirements of the Anthropic SDK for TypeScript, installed as `@anthropic-ai/sdk`.